Three kinds of tool turn can come back from the Claude API, and one handler deals with them. Client calls alone, or client calls mixed with server calls, get the same reply: a user message of `tool_result` blocks. Server calls alone normally arrive with their results, leaving nothing to answer. Add one more check for a server-only turn that was suspended and must be re-sent unchanged, as signaled for example by `stop_reason: "pause_turn"`; requests that enable Resumable Messages (beta) use the resumption token for that case.